A fact-checker working through an earnings note needs to trace three claims: a revenue beat, a raised forecast from management, and a customer count. The sample citations in the earnings-analysis skill, part of the earnings-reviewer plugin in Anthropic's financial-services repository, show how each is footnoted, with numbered notes and hyperlinked document names. A beat or miss cites the consensus provider with its as-of date and the dated earnings release:

```
Revenue of $2.45B beat consensus of $2.39B by $60M (2.5%)¹

¹ Bloomberg consensus as of market close November 6, 2024; Company earnings release November 7, 2024
```

A guidance change cites the earnings call, its date and the speaker's remarks (the sample has "CFO prepared remarks"), plus the earlier call that gave the prior guidance. A key metric cites the 10-Q page and the investor presentation slide, page 23 and slide 8 in the sample.